**Valid JSON, unfinished work**

A real-estate site uses the Claude Messages API to produce listing summaries as schema-conforming JSON. One input, a price estimate, comes from a slow service run as an async tool. The backend publishes any response that parses, and some listings have gone live without their estimate.

Structured outputs are supported with async tools, but Claude can end its turn while a call is still running. A well-formed JSON response therefore isn't always the final answer.

There are two ways to tell the difference. The developer can add a field to the schema that states whether the work has finished, for instance a boolean named `work_finished`, and publish only when it is true. Alternatively, the backend can consult its own record of running calls and treat the response as final only when none remain open.